**Code review: execution logging in ActionsManager**

Under review is the logging path of `ActionsManager`, the TypeScript class that runs one-click actions in the email-agent demo of anthropics/claude-agent-sdk-demos (Actions Specification v2).

```typescript
private async logExecution(entry: ActionLogEntry) {
  try {
    const date = new Date().toISOString().split("T")[0];
    const logFile = join(this.logsDir, `${date}.jsonl`);
    await appendFile(logFile, JSON.stringify(entry) + "\n");
  } catch (error) {
    console.error("Failed to log action execution:", error);
  }
}
```

**Location.** `logsDir` is `agent/custom_scripts/.logs/actions`, and templates come from `agent/custom_scripts/actions`. Both are joined to `process.cwd()`, so the working directory decides where logs land. The constructor's `ensureLogsDir()` creates a missing logs folder with a recursive `mkdir`.

**Format.** Every executed action adds one JSON line to a file named `YYYY-MM-DD.jsonl`, one file per day. An entry has `timestamp`, `instanceId`, `templateId`, `sessionId`, `params`, `result`, `duration` in milliseconds, and `error`. Note that `params` is written in full, so everything the agent put into the action's parameters is stored on disk.

**Write failures.** The `catch` block only prints with `console.error`. The action's result is returned regardless, and the caller gets no sign that the entry was lost.

**Gaps in coverage.** `executeAction()` has two early returns: `Action instance not found` for an unknown instance ID and `Template "<templateId>" not found` for a template that isn't loaded. Both leave the method before `logExecution()` is reached, so those attempts are absent from the files.

**Reading logs back.** `getTemplateLogs(templateId, limit = 50)` is a stub that always returns `[]`. An empty result says nothing about whether a template ran. A working version would read the JSONL files and filter by `templateId`, much like `ListenersManager.getListenerLogs()`.